A small exhibition was the feeling that Anthropic said it was aiming for when it picked, one by one, the artifacts to feature for public browsing. At the launch on December 9, 2026, the selection began with work by Anthropic's own people and by a few invited creators, each piece being something its maker had described to Claude. The curated collection appears on the public Explore page in Claude.